**Q: Any rules of thumb for keeping a Zoom Linux bot from falling over?**

The Meeting SDK Linux guide in the Zoom plugin, part of Anthropic's knowledge-work-plugins repository, lists four resilience patterns:

1. Always check `CanXXX()` before calling `XXX()`. For example, check `CanStartRawRecording()` before calling `StartRawRecording()`.
2. Have fallback authentication methods, in the order OBF → ZAK → password-only. OBF and ZAK are the token types a bot can supply when joining a meeting.
3. Detect capabilities instead of assuming them.
4. Use error codes to adapt behavior. The guide's own code does this by trying local recording when the raw recording check returns anything other than `SDKERR_SUCCESS`.